**Tracking advisor tokens for each item in a batch**

Developers who send Claude requests through batch processing can still let the executor model consult a stronger model, and they can see the token breakdown request by request. The breakdown sits in `usage.iterations`, which is reported per item. That matters for cost tracking, since top-level `usage` fields cover executor tokens only. The feature that works in batches this way is the advisor tool, `advisor_20260301`, a beta enabled by the header `advisor-tool-2026-03-01`.